Lacking an exemption that covers the Cyber Verification Program is a reason to talk to Anthropic about options. A data retention exemption authorizes Claude Mythos or Claude Fable models under Legacy ZDR, and a Legacy ZDR workspace gets no program access without one that covers the program. The right contact depends on what the organization already has. With an account team, it goes to the Anthropic account team. Without one, it turns to the Anthropic sales team.